**Code Review: A Custom Eval Runner for a Claude API App**

A team submits its own eval runner ahead of hill-climbing, the loop of running a fixed eval, changing the app and measuring again. The pull request describes three behaviors: the runner logs the model name from its config file, it resends failed requests immediately without recording the attempts, and one gating grader inspects a path in the host repository. The review follows.

**Comment 1: the logged model comes from config.** The config records what was requested, not what served the request. Run one smoke case and read `model` from the response. A silent server-side substitution would invalidate every comparison between variants, and only the response value can reveal it.

**Comment 2: retries are immediate and invisible.** Request retries should back off with jitter, meaning a randomized delay, and each one should be counted. This runner absorbs them silently, so please add both the backoff and the count.

**Note on comments 1 and 2.** The eval runner scaffold `runner-scaffold.mjs` asserts both properties by default: the served `model` taken from the response, and retries that back off with jitter and are counted. Because this runner is user-supplied, it gets neither assertion from the scaffold, and the two checks have to be carried out separately.

**Comment 3: the grader reaches outside its fixture.** A fixture is the controlled setup for a case. A grader that gates decisions has to read the artifact the agent actually writes, and its verdict must not be flippable by host repo state, pre-seeded files or the wall clock. As written, this grader measures the environment and not the agent. Point it at the agent's output before round 1.